A wedding photographer named Idris has tidied his Google Drive the same way twice: download a batch of files to his laptop, sort them into local folders, then upload everything again. The round trip is slow, and he assumes that any assistant would need the same detour.

Claude in Chrome does not. This browser extension, available to all paid Claude subscribers, works directly inside Google Drive through the browser, in the very interface that Idris clicks through himself. It can see his files, create folders and move things around, and nothing is downloaded or uploaded along the way. Idris logs into Google Drive in Chrome, describes the organization he wants, and Claude makes the changes in place, in the Drive itself.